Which HTTP method changes an existing agent or session in Claude Managed Agents (beta)? The answer is `POST`, sent to the URL that the resource is read from. A hand-written HTTP client that already fetches an agent with `GET /v1/agents/{agent_id}` (GetAgent) keeps that path and switches the method to `POST` to change the configuration, which is UpdateAgent. Sessions follow the same pattern: `GET /v1/sessions/{session_id}` is GetSession, and `POST /v1/sessions/{session_id}` is UpdateSession.